An engineer reading a trace for a TypeScript order service might want the Claude API's part of a request to sit under the order step that caused it. With OpenTelemetry and the Anthropic TypeScript SDK, the condition is where the call is made: it must run inside a span (a recorded unit of work) that the service itself opened. The outermost level is then the service's span. Directly inside it is the SDK span, and inside that, at the deepest level, is the Claude API span. The SDK span is the link between the other two.